The operations head of a freight brokerage wants to prove that a trial AI tool makes work faster without making it sloppier, and he needs examples of numbers to track. Anthropic's Enterprise AI Transformation Guide covers speed with efficiency measures, which document time saved and productivity improvements. Its illustrations include reducing contract review time from 2 hours to 30 minutes and enabling customer service agents to handle 13.8% more inquiries per hour. For sloppiness it offers quality metrics, which ensure AI outputs meet organizational standards through measures like 95% accuracy in data extraction, error rates below 5%, or first-pass approval rates for AI-generated content. These figures are examples of the kind of metric to set. He would define his own concrete measures in both dimensions and have stakeholders accept them before the pilot launches.